Amara is drawing a trend chart for her startup's board deck, with consumption and spending plotted over time. She had started writing her own code to group records by period. The Anthropic TypeScript SDK's beta organization analytics resource offers reports whose results come as time buckets, meaning figures grouped by time interval.

The usage version is `client.beta.organization.analytics.usageReport.list({ ...params })`. It calls GET /v1/organizations/analytics/usage_report and returns `BetaAnalyticsUsageReportTimeBucketsReportPageCursor`. The cost version is `client.beta.organization.analytics.costReport.list({ ...params })`, which calls GET /v1/organizations/analytics/cost_report and returns `BetaAnalyticsCostReportTimeBucketsReportPageCursor`.

```typescript
// client: Anthropic TypeScript SDK client; params: request parameters
const usageBuckets = await client.beta.organization.analytics.usageReport.list({ ...params });
const costBuckets = await client.beta.organization.analytics.costReport.list({ ...params });
```

The SDK properties are camelCase (`usageReport`, `costReport`), while the HTTP paths use underscores. Both results are page cursors, which are paged lists.